# Comparing the Tool Files in computer-use-best-practices

Anthropic's `computer-use-best-practices` quickstart, part of the `anthropics/claude-quickstarts` repository, defines its computer-use and browser-use tools explicitly in `computer_use/tools/`. The project is an instructional, macOS-only reference implementation, and running it outside a virtual machine is strongly discouraged.

Two files in the directory provide shared building blocks. `base.py` defines `Tool`, an abstract base class, and `ToolCollection`. `result.py` defines `ToolResult` together with helpers for image and document content blocks. The other six files implement tools:

| File | What it does | Detail |
|---|---|---|
| `computer.py` | Screen control | Uses pyautogui; includes zoom and key aliasing |
| `browser.py` | Browser control | Drives headless Chromium through Playwright |
| `batch.py` | Chains predictable actions in one turn | Implements `computer_batch` and `browser_batch` |
| `editor.py` | File operations | view, create, str_replace and insert in the scratch directory |
| `shell.py` | Code execution | Sandboxed bash and python with an output cap |
| `open_app.py` | Opens applications | Runs `open -a ...` |

The sandbox behind the shell tools is macOS's `sandbox-exec`, and its profile is stored outside the tools directory, at `sandbox/default.sb`.

One level up, `computer_use/__main__.py` is the CLI entrypoint and is where `build_tools()` and `build_system_prompt()` are found. The streaming sampling loop and its retry handling are in `computer_use/loop.py`, which also carries the wiring for compaction (server-side conversation summarization) and for the advisor. The advisor is the one tool with no file in `computer_use/tools/`, because it runs entirely on Anthropic's side.